Claude Platform on AWS and Claude Models on Google Cloud (Anthropic managed) do not offer memory stores for Claude Managed Agents sessions in self-hosted sandboxes. A self-hosted sandbox is an environment created with `config.type: "self_hosted"`, where tools execute on infrastructure you control. Where the feature is available, a session attaches up to 8 stores through `resources` entries of type `memory_store`, and a Python, TypeScript or Go SDK worker downloads and syncs them.